Ingrid owns the organization for a public health lab in Claude for Government and wants to add one connector for her scientists. Worried about wiping out the connectors that the tenant administrator already provides, she starts copying their names into a spreadsheet so that she can re-enter them all.

She can drop the spreadsheet. On the Config page, connectors and plugins are settings of the collection kind, and a collection accumulates entries from each level of the chain, which runs from the Anthropic default through the tenant, tenant-wide group settings and the organization to organization group settings. Her organization's entry joins what the levels above supplied.

Her caution would be right for other lists. A list of network hosts is a simple value, where a lower level's list replaces the one above it.